**Q: What are turn-scoped system messages really for? I run a long client-side tool loop and wonder if they fit.**

Your case is their main use: a per-turn reminder in a tool loop. Whenever you want Claude to see the reminder, append a system message like this one after the `user` message that carries the `tool_result` blocks:

```json
{
  "role": "system",
  "clear_at": "next_user_message",
  "content": "First privately list what you need next; then request every item that doesn't depend on another's result in this one response."
}
```

The `clear_at` value means that the text reaches the model only until a later user message appears, including one with only tool results. This Messages API feature is in beta and needs the header `mid-conversation-system-clear-at-2026-08-21`.